# Scenario: a Safety Case seen from the customer's side on Google Cloud Storage

In this invented example, Harbor Logistics uses a product that a vendor built on Claude Platform. Harbor holds its own Google Cloud Storage bucket under Enterprise Frontier Safeguards (EFS), and the vendor has linked a workspace to Harbor's user profile. Transcripts and Safety Cases are among the things EFS delivers to buckets.

**Finding out.** No notification about a Safety Case comes from Anthropic. Harbor's engineer, Priya, learns of this one because she set up alerts for new files when the vendor briefed her team.

**Knowing where to look.** Priya already knows Harbor's own folders in the bucket. She checked them for new objects when the vendor sent test requests before go-live, and on Google Cloud Storage those folders are also where a customer answers a Safety Case.

**Reading the Transcripts.** She notices that the vendor's system prompt is absent, along with the tool definitions, the MCP server definitions, and the output schemas. Nothing is broken: on Claude Platform, Transcripts for a customer who holds their own bucket leave those four parts out.

**Asking the vendor to reply.** Priya's manager suggests letting the vendor handle it. The vendor explains that it can't respond on a customer's behalf. The answer is a response file, and Harbor has to supply it.

**Running short of time.** On day five, a colleague whose input Priya needs is away. A Safety Case has a 7-day response period, and a customer who needs longer has to tell the platform company before that period ends. Priya writes to the vendor that afternoon, then continues preparing the response file for Harbor's own folders.